**Allow images and PDFs by URL: default state and availability**

**Allow images and PDFs by URL** starts out enabled for an organization. It controls whether images and PDFs can be supplied to Claude by link, and an organization admin can disable it at https://platform.claude.com/settings/capabilities, the **Capabilities** page of the Claude Console. Allow as much as an hour for a change to apply. Three platforms have the setting, and no others do: the Claude API, Claude Platform on AWS, and Claude Models on Google Cloud (Anthropic managed).